Every `tool_use` block for a client tool on the Claude API needs a `tool_result` in reply, even when things went wrong. If the tool failed, or the call itself was invalid, send the result anyway and mark it as a failure. Because Claude might then try the tool again through a fresh `tool_use` block, your loop should allow only a limited number of retries. The marker is the field `is_error` with the value `true`.